To learn how far Claude Code or Claude Cowork has spread in an organization on the Enterprise plan, ask Claude "Show me Claude Code adoption," "What percentage of our users are using Claude Code?" or "Show me Cowork adoption." You can likewise find out which connectors Cowork users rely on, which connectors are in use generally, and which skills see the most use. Analytics chat, found under Analytics in Claude, is the feature that answers these questions.